Member analytics, when switched off in a Claude Enterprise organization on usage-based billing, removes several items from each user's Settings > Usage page. The hourly view goes away, along with the comparison with last week, daily spend, and the breakdowns of which products, models, and skills the user relies on. Three things remain visible: spend this month, any spend limits, and signed-in devices.